Bartholomew runs a two-person consultancy whose Zoom integration has been logging failed calls day after day, and he asks whether ignoring them is harmless. It is not, according to the API Architecture guide in the Zoom plugin's rest-api skill. Zoom may disable an app that has a consistently high error-to-request ratio, meaning a large share of its API requests keep ending in errors. The warning concerns a sustained pattern and says Zoom may act, which leaves the app at risk for as long as the failures continue. The guide's advice is to build robust error handling and graceful retry logic into the integration. For Bartholomew, that means treating the failing calls as something to handle in code instead of letting the same errors pile up.